Comparing a Claude workspace's override with the organization's setting takes no second request, because the Rate Limits API puts both numbers on the same limiter object. In the default response from `/v1/organizations/workspaces/{workspace_id}/rate_limits`, `type` names the limiter, `value` gives the override and `source` reads `{"type": "workspace"}`. An example pairs an `input_tokens_per_minute` override of 500000 with an organization figure of 10000000. That second figure, or `null` if the organization has configured nothing for the limiter type, is in `org_limit`.